**Grounds for proposing an MCP deprecation**

Yuki maintains a Model Context Protocol (MCP) SDK and spends hours each month on code for a capability that almost nobody appears to call. She wonders whether low usage is a legitimate reason to ask for its retirement.

It is one of four grounds in the MCP feature lifecycle policy. A feature may be proposed for deprecation when:

- another feature covering the same use cases has superseded it,
- it presents a security, privacy, or interoperability risk that cannot be mitigated in place,
- ecosystem telemetry or SDK maintainer consensus indicates negligible adoption relative to its maintenance cost, or
- the Core Maintainers deem it appropriate for any other reason.

Yuki's case fits the third ground, provided that telemetry or consensus among SDK maintainers supports it. Deprecation requires a Specification Enhancement Proposal (SEP), in which she states her rationale against these criteria.